**Q: `bundle exec ruby client.rb ./server/weather.rb` can't seem to find my server. What do I check?**

For server path problems with the Ruby client from the Model Context Protocol (MCP) "Build an MCP client" tutorial, start by double-checking that the path to the server script is correct. If a relative path such as `./server/weather.rb` isn't working, switch to the absolute path:

```bash
bundle exec ruby client.rb /Users/username/projects/mcp-server/weather.rb
```

Then verify the file extension: `.py` for a Python server, `.js` for a Node.js server, or `.rb` for a Ruby server. The extension matters because the client uses `File.extname` to determine the type of server script. On Windows, also make sure that the path uses forward slashes or escaped backslashes.